A developer building a grant-writing assistant wants the interface to announce that a job stopped at its spending limit, along with the amount spent. She needs to know which signals arrive and in what sequence.

When a session in Claude Managed Agents (beta, header `managed-agents-2026-04-01`) reaches its session budget, the event stream delivers, in order:

1. `session.thread_status_idle` with `stop_reason` `budget_reached`, as each thread pauses
2. `session.usage`, carrying cumulative usage and list cost (spend at public list rates)
3. `session.status_idle` with `stop_reason` `budget_reached`

The usage event always comes directly before that session-level idle event. Her handler can store the list cost from `session.usage` and display it as soon as `session.status_idle` arrives. Where workflow runs are open, each run that is not idle already also receives a `workflow_run.status_idle` event.